**Q: When Claude builds a skill using skill-creator, is it allowed to jump around or drop steps?**

The instructions say to go in order. The skill-creator skill, whose original text is kept in Anthropic's plugin-dev plugin, tells Claude to follow its "Skill Creation Process" in sequence when creating a skill. Steps may be skipped only if there is a clear reason why they are not applicable.

Step 1, "Understanding the Skill with Concrete Examples," shows how narrow that exception is. It should be skipped only when the skill's usage patterns are already clearly understood, and the guide says it remains valuable even when working with an existing skill. Step 2, "Planning the Reusable Skill Contents," follows it.